**Post-baseline split check**

The post-baseline split check compares mean scores on the train and test slices once the unmodified Claude-powered app has run across the full eval. Train is the slice whose transcripts are read to propose changes, and test is held out. The two means should agree within noise. If they do not, the split is drawn again, and this happens before round 1 of the hill-climb, the loop that changes the app and re-scores it each round.